Someone who invented a garden tool in her shed in Scotland has never hired a lawyer and does not know where to begin looking for one who handles patents.

Anthropic's claude-for-legal ip-legal plugin includes `/ip-legal:fto-triage`, a skill that takes a first look at patents that might block a product. Its message for non-lawyers names a professional regulator's referral service as a starting point for finding counsel:

- United States: the state bar
- England & Wales: the SRA or the Bar Standards Board
- Scotland, Northern Ireland, Ireland, Canada or Australia: the Law Society
- elsewhere: the jurisdiction's equivalent

For the inventor, that means the Law Society's referral service. The skill advises asking specifically for registered patent counsel when making that request. It notes separately, for US work, that not every lawyer is registered for patents.